A site-reliability engineer wants to ask Claude about log snippets from her terminal, through the company's AWS account. Her current workaround is a long cURL command pasted from a notes file.

The `ant` CLI is shorter. Its latest version sends requests to Amazon Bedrock's `bedrock-runtime` endpoint once it is given a Bedrock region. There are two ways to supply one: set the environment variable `ANTHROPIC_BEDROCK_REGION`, or pass the flag `--bedrock-region`. With the variable, a call to Claude Opus 5.6 looks like this:

```bash
ANTHROPIC_BEDROCK_REGION=us-west-2 ant messages create \
  --model global.anthropic.claude-opus-5-6 \
  --max-tokens 1024 \
  --message '{role: user, content: "Hello, world"}'
```

The `--model` value is a Bedrock inference profile ID: the `global` prefix plus the base model ID. Claude Opus 5.6 is a Covered Model, so its data retention requirement must be met beforehand.